**Someone pointed Claude at a ZIP download. I expected `unsupported_content_type` from web fetch and saw `content_too_large`. How come?**

A fetch can return content that isn't text, HTML, or PDF, a ZIP file included. If the Claude API estimates that it won't fit in the remaining context window, the result can be `content_too_large`. That check doesn't apply to fetches from dynamic filtering, where Claude's code filters the content first. The same code appears when a fetched PDF would push the request past the PDF page or size limits.

As for `unsupported_content_type`, the web fetch tool returns it for types it doesn't support. Text, HTML, and PDF are supported, but that set can expand without notice, so don't depend on this error to block other types.